reddit-ads-community-targeting is one of the skills in Reddit Ads Optimizer – Automations.app, a plugin that can be added to Claude from the Claude marketplace. The listing says the skill maps Reddit communities, interests and keywords to hypotheses. It also states two limits on how the mapping is done: the skill does not scrape, and it does not infer personal traits.